**Which Python signature produces which schema entry**

An entry of `{"format": "date", "type": "string"}` in a tool definition from the MCP Python SDK traces back to a date-typed input such as `day: date`. The plain `{"type": "integer"}` comes from `hour: int`. When the entry reads `{"default": 1, "type": "integer"}`, the function declared `people: int = 1`. All three appear as properties of the `inputSchema` that Claude reads, generated from this signature:

```python
@mcp.tool()
async def find_available_rooms(
    day: date, hour: int, people: int = 1
) -> dict[str, Any]:
    ...
```